Amazon Bedrock, Claude Platform on AWS, Claude Models on Google Cloud (Anthropic managed), and the Claude API share the same release status for Anthropic's managed agent feature: it is in beta on all four. If you come across the string `managed-agents-2026-04-01`, you are looking at that feature's beta header, and the feature is Claude Managed Agents.